Dictation and voice mode are two separate speech features in the Claude apps. Dictation converts what you say into text, so you can enter a prompt by speaking instead of typing it. Voice mode is a full two-way conversation: you speak to Claude, and Claude speaks back. The difference lies in whether speech only fills in your prompt or carries both sides of the exchange.